Tool definitions and a system prompt that stay identical, byte for byte, across a service's Claude API calls are paid for as input on every request. A cost review asks what that repeated input would cost if it were read from cache, using the cache-read price of whichever model serves the traffic. No single figure covers all models, because each one's read price is its own fraction of base input. The estimate produced this way is called the caching ceiling.